An observability engineer, Hannah, has pointed Claude Desktop on third-party (3P) at her company's monitoring collector, but nothing arrives from the laptops. The address in the configuration is correct, and she suspects the network.

When OpenTelemetry export is configured in Claude Desktop on 3P, the perimeter firewall, the corporate control over what a device can reach, must allow the host of `otlpEndpoint`. That setting is a URL that Hannah chose herself, so there is no fixed hostname to copy. She takes the host from her own value.

A configured URL can name a port other than 443, and `otlpEndpoint` can use plain `http://`. The **Egress** section of the in-app configuration window computes the allowlist from current settings and shows such an entry as `host:port` in the text file it exports, which Hannah can hand to the firewall team.